**Q: Assertion signed by the customer's own identity provider, not Claude. Which claim identifies the user?**

Use two claims as a pair: `iss` and `sub`. In Enterprise Managed Auth for Claude connectors, available on Team and Enterprise plans, an identity provider-issued assertion is a JWT that the customer's identity provider signs under its own issuer URL. Your authorization server matches the issuer and subject together against the members of the workspace that the assertion resolved to.

The assertion is based on the Identity Assertion JWT Authorization Grant (ID-JAG) format, which requires `sub` to match the subject your product receives when that same user signs in through SSO. Claude-issued assertions follow a different rule and are matched by `email`.